**Comparison: hepatic and renal templates in the clinical-trial-protocol skill**

Anthropic's clinical-trial-protocol skill, in the anthropics/healthcare repository, has Claude produce 3-5 dose modification tables for protocol Section 6.2, one for each major toxicity category relevant to the drug. Two of its four templates (the others are hematologic and intervention-specific) cover the liver and the kidney. They supply example rows for preliminary protocols that still require professional consultation.

**Columns.** Both tables list toxicity, grade, action, hold until, dose level on restart and discontinuation criteria. The hepatic table uses the CTCAE severity grade, while the renal table uses CTCAE grade or creatinine clearance (CrCl).

**Reference value.** Hepatic grades are multiples of the upper limit of normal (ULN). Creatinine grades are multiples of baseline.

**Grade 2.** Only the renal table has such a row: creatinine at 1.5-3× baseline continues at the same dose with weekly monitoring.

**Grade 3.** ALT/AST at >5-20× ULN is held until ≤2.5× ULN or baseline, with a one-level reduction only if recovery takes more than 14 days. Bilirubin at >3-10× ULN is held until ≤1.5× ULN and reduced one level. Creatinine at >3-6× baseline is held until ≤1.5× baseline or CrCl ≥50 mL/min, then reduced one level.

**Grade 4.** ALT/AST above 20× ULN is held to the same ≤2.5× ULN or baseline target and always restarts one level lower. Bilirubin above 10× ULN means permanent discontinuation, as does creatinine above 6× baseline or dialysis.

**Rows without a grade.** Drug-induced hepatitis, defined as ALT/AST >3× ULN AND bilirubin >2× ULN, is permanently discontinued. In the renal table, CrCl of 30-50 mL/min reduces the dose one level, and CrCl <30 mL/min means hold or discontinue.